**Full tool list for Ramp on the Claude marketplace?**

The Ramp listing in the Claude marketplace, which is for analyzing spend and handling expenses, bills and approvals in Ramp, names 17 tools. In the listing's order, they are:

```
execute_query
clear_table
load_spend_export
load_spend_exports
load_purchase_orders
load_cards
load_limits
load_entities
load_departments
load_users
load_memos
load_locations
load_spend_programs
load_vendors
get_ramp_categories
submit_feedback
get_current_user
```

Two names differ by a single letter: `load_spend_export` and `load_spend_exports` are listed as separate tools. The listing gives only the names of the 17 tools, without parameters or a description for each one.